**Q: I want to get live audio and transcripts out of Zoom meetings. Do I have to build a bot that joins the call?**

No. The Zoom plugin in Anthropic's knowledge-work-plugins GitHub repository (under `partner-built/zoom-plugin`) has a use-case page called "Real-Time Media Streams" that covers a route with no bot. It describes Zoom RTMS, short for Realtime Media Streams, as WebSocket-based access to live meeting media. Through RTMS an app can receive audio, video, transcripts, chat and screen share from Zoom meetings. The page names real-time AI processing, transcription, analysis and recording as the purposes, and it stresses that all of this works "without meeting bots."